# Standing context in Claude Code Projects

A project in Claude Code Projects (public beta on Pro, Max, Ultra, Team, and Enterprise plans) is one ongoing conversation in which Claude starts a thread for each task. Three kinds of standing context carry across those threads, and you set each one once.

**Project instructions** are text sent to each new thread and to Claude in the project conversation. They are the brief a thread starts from. The gear in the project header opens **Project settings**, where they sit under **General > Project instructions**. You can also ask Claude to change them.

**Project memory** is a set of notes Claude keeps about the project, stored as files: requirements, decisions, pitfalls. You add or remove a note by asking Claude, in the project conversation or any cloud thread, to remember or forget it. **Project settings > Memory** lets you read the files and delete any of them except `MEMORY.md`. Memory must be on in claude.ai for Claude to read and save these notes. Project memory is separate from the auto memory of your local sessions.

**Repositories, files, and environment** define what a cloud thread works with. Every cloud thread clones the project's repositories, can read its folders and files under `/mnt/project-files`, and runs in its cloud environment. Repositories and environment are set in **Project settings > Environment**, and Claude can add a repository if you ask in the conversation. Files and folders go in the **Context** tab.

Repositories bring one more input. When a cloud thread starts, it reads the `CLAUDE.md` files in the project's repositories. Instructions about a single repository therefore belong in its `CLAUDE.md`, and notes about the project as a whole belong in project memory.